Before her team writes any code, Amara, a product manager at a travel agency, needs to know how many ways there are to bring Zoom's support channels into web-based tools, so she can scope the project.

The `contact-center/web` skill in the partner-built Zoom plugin for Claude, published in Anthropic's knowledge-work-plugins repository, describes three integration modes for Zoom Contact Center on the web:

1. A Contact Center App inside the Zoom client, built on the Zoom Apps SDK engagement APIs and events.
2. An external website embed, using the Campaign SDK and web scripts (the `zoomCampaignSdk` pattern) or the video client initialization pattern.
3. Smart Embed, an iframe combined with a `postMessage` event contract.

Each mode rests on a different mechanism, so Amara's first scoping decision is which of the three fits: an app in the Zoom client, an embed on the agency's own site, or Smart Embed.